An administrator has connected several MCP servers to Claude Code so that his team can reach external services. Fearing that all those tool descriptions would crowd out the code Claude needs to read, he tells people to disconnect servers they aren't using that day.

By default, the cost is smaller than he fears. Claude Code defers MCP tool definitions and loads them on demand through tool search. Until Claude uses a specific tool, only the tool names and the server instructions take up room in the context window, the space that also holds conversation history, file contents, and command outputs. A connected but unused server therefore costs its names and instructions, not its full definitions. To check the actual usage in a session, he can run:

```
/context
```